Web fetch, the Claude API server tool that retrieves content from URLs, can be used in a configuration eligible for Zero Data Retention (ZDR). That eligibility does not determine what the fetched website keeps. When Claude fetches content from a site, the publisher of that site might retain any parameters that were passed in the URL, even though the tool's configuration is ZDR-eligible.